**Q: Round two of tuning my Claude app against an eval, and the analyzer subagent wants to edit a tool description instead of the prompt. Isn't this loop supposed to be about prompt wording?**

Prompt wording is just one lever. Especially early in an eval hill-climbing loop, it's fine for the analyzer (the subagent that reads train-split transcripts and proposes each round's change) to suggest a different lever entirely, such as a tool description or an API parameter, rather than another phrasing of the same sentence.

The purpose is to find the headroom, meaning the part of the app where score can still be gained, and that exploration can be worth a round. Check that the tool description isn't on your off-limits list, then test it like any other change.